Mei, an operations lead at a logistics software company, has been asked which of the product team's everyday tools Claude could draw on. She needs a quick map of the kinds of software covered before checking individual vendors.

Anthropic's product-management plugin, designed primarily for Cowork and also working in Claude Code, includes MCP connections, which are the links between Claude and outside tools. They fall into seven categories: chat, project tracker, knowledge base, design, product analytics, user feedback, and meeting transcription.

Each category has named tools. Chat is Slack. Project tracking is Linear, Asana, monday.com, ClickUp, or Atlassian. The knowledge base is Notion and design is Figma. Product analytics is Amplitude or Pendo, user feedback is Intercom, and meeting transcription is Fireflies. Mei can sort her team's tools under those seven headings and see which ones match.